**Our credential service maps people by email address. The Claude Code session token always has the creator's email, right?**

Not always. In a Claude Code self-hosted environment (public beta on Team and Enterprise plans), your wrapper script can read the email from the `.act.email` claim of the session JWT, but the token carries it only when the surface that created the session recorded it. A CLI-dispatched session can lack it, so the wrapper must handle its absence. One option is to refuse the session:

```bash
EMAIL=$("$CLAUDE_RUNNER_CLAUDE_BIN" self-hosted-runner decode-token \
 | jq -re '.act.email') \
 || { echo "no creator email" >&2; exit 1; }
```

Using `jq -re` makes a missing claim exit non-zero instead of yielding the string `null`. If your exchange can accept another key, `.act.sub` holds the stable Anthropic user ID for human creators.